Lucia is building an internal admin tool for a university research lab. She has sketched a form that pauses Claude API trace delivery, with a drop-down where the operator picks why it was paused.

The drop-down has nothing to map to. In the Claude API's beta Telemetry Destinations, the state to set on a destination (an OpenTelemetry destination registered for an organization) is given by `type` alone:

```
BetaTelemetryDestinationStateParams = BetaTelemetryDestinationStateEnabledParams or BetaTelemetryDestinationStateDisabledParams
```

A caller can't set the `reason` of a disabled state, because only the API sets it. When a caller disables an enabled destination, the reason is `caller`. Lucia's form needs only a choice between enabled and disabled, and it can display `reason` as a read-only value.